**Run is sitting on a permission prompt and I shut it down. Does the prompt get cancelled?**

It depends on how you stop the `claude -p` run. Sending SIGTERM straight to the Claude Code process leaves the permission prompt unanswered.

Closing the session from your program through the Agent SDK behaves differently. The SDK ends Claude Code's input before it sends any signal, and Claude Code cancels the pending prompt as soon as that input ends. So the prompt is cancelled in the SDK case and left unanswered in the direct SIGTERM case.